**Q: How would I check selectivity against PD-L1's nearest relative, or cross-reactivity with animal versions, in the binder-gauntlet sample?**

For selectivity, the PD-L1 reference panel of the binder-gauntlet skill (anthropics/life-sciences) offers an optional paralogue or counter-target control: the IgV domain of human PD-L2, the closest paralogue of PD-L1. Its sequence comes from UniProt Q9BQ51, fetched as `controls/Q9BQ51.fasta`, and the domain boundaries are to be chosen from that entry's annotation. For species cross-reactivity, which falls under the gauntlet's check A6, you add the mouse and cynomolgus PD-L1 IgV domains from UniProt in the same way. The PD-L2 control is optional, and the mouse and cynomolgus domains are additions to the listed panel.